`/product-legal:launch-review` is the command that runs the launch-review skill from the product-legal plugin in Anthropic's claude-for-legal repository. Its argument is one of three things: a PRD (product requirements document) file, a Drive link, or a tracker ticket ID. A call with a ticket ID looks like this:

```
/product-legal:launch-review PROJ-1234
```

The skill's description lists the requests it is meant for, including "review this launch", "legal review for [feature]", "can we ship this" and "what are the legal issues with [product]".